**When a WebSocket to Zoom RTMS times out**

A server URL saved from an earlier webhook may have expired, so an app whose WebSocket connection times out should take its URL from a fresh webhook payload and not from a cache. Two other suspects are general network trouble, handled by checking connectivity, and a firewall that blocks WebSocket traffic, handled by allowing WSS (secure WebSocket) through it. The partner-built Zoom Plugin for Claude names these three as causes of Zoom RTMS connection timeouts.